An integrator named Omar connects a note-taking app over HTTP to a file-storage Model Context Protocol (MCP) server. Browsing works, but the first attempt to save a document fails, and he wants to know how to read the reply.

An example of an insufficient-scope response under the MCP authorization specification, version 2026-07-28, looks like this:

```http
HTTP/1.1 403 Forbidden
WWW-Authenticate: Bearer error="insufficient_scope",
                         scope="files:write",
                         resource_metadata="https://mcp.example.com/.well-known/oauth-protected-resource",
                         error_description="File write permission required for this operation"
```

The 403 status together with `error="insufficient_scope"` tells Omar that the app's token lacks a permission the operation needs. The `scope` value names that permission, here `files:write`. The `resource_metadata` value is the URI of the server's Protected Resource Metadata document. The final parameter, `error_description`, is optional text for people, and here it says that file write permission is required for the operation.